**Unknown `type` values in `BetaManagedAgentsBedrockMemoryActor`**

`BetaManagedAgentsBedrockMemoryActor` is the union type that records who wrote a memory version in the beta Managed Agents API on Amazon Bedrock. The Memory Versions reference attaches an instruction for developers who read it: "Treat a `type` you don't know as an unknown writer." Code that recognizes some writers, such as the `session_actor` recorded for a write through a memory tool, should handle any unfamiliar `type` value as a writer it cannot identify.